"We check addresses twice already," says the developer of a coworking-desk finder when operations asks for network rules. His agent, built on the beta browser toolset in the Anthropic TypeScript SDK (Python has the same toolset), vets each `navigate` URL with a URL policy and filters page requests in the driver.

Each check has a gap. The URL policy reads the address as written and doesn't see where a name resolves. Request interception can't see every request the browser makes; a hook like Playwright's `context.route` misses WebSocket handshakes, service-worker requests and redirect hops. An egress policy, a set of outbound limits enforced by the container's network, covers both gaps, so the deployment needs it as a third layer.

Where the rules are enforced has a consequence too. Those applied outside the browser's container don't see loopback inside it.